**Didn't JPMorganChase's wealth management teams have to cut back on testing to move faster with Claude Code?**

No, Anthropic reported the opposite. Its November 9, 2026 article said Claude Code had become part of the engineering workflow in JPMorganChase's Asset & Wealth Management business, and that teams there were moving faster while putting every change through more rigorous testing before it reached clients. By Anthropic's account, the gain in speed and the stricter testing came together.